`ip-legal:fto-triage`, the FTO triage skill in Anthropic's claude-for-legal repository, uses the same mechanics as the `/claim-chart` skill of the `litigation-legal` plugin, but from the posture of the party that might be accused. The `/claim-chart` instructions tell Claude that when the user is evaluating their own product against a third-party patent, the work should be routed to FTO triage while keeping the claim-chart skill's format.